A news site writes captions for pictures that already sit at web addresses. Its script downloads each file, encodes it, and pastes the long string into the request, which is extra code to maintain.

The Claude Messages API can take the address directly. An `image` block whose `source` has `type` set to `url` needs just the `url` field there, with no encoded data. Place it in the `user` message's `content` array and follow it with a `text` block that asks the question. This Python call uses Claude Opus 5.6:

```python
import anthropic

message = anthropic.Anthropic().messages.create(
    model="claude-opus-5-6",
    max_tokens=1024,
    messages=[{
        "role": "user",
        "content": [
            {
                "type": "image",
                "source": {
                    "type": "url",
                    "url": "https://platform.claude.com/docs/images/vision-example.jpg",
                },
            },
            {"type": "text", "text": "What is in the above image?"},
        ],
    }],
)
```

The download and encoding steps can be deleted from the script.